A competitor comparison deck, a metrics summary and a prepared calendar are three results Anthropic uses to illustrate its browser extension. For the deck, competitors' pricing, features and positioning are gathered from their sites and Claude Cowork assembles the PowerPoint. For the summary, numbers come from an analytics dashboard without exports or manual copying. Meeting preparation draws on the calendar and email threads and includes booking missing rooms. The browser work in each case is done by Claude in Chrome.